**Q: What numbers did keyword-plus-vector search get in the Claude contextual retrieval cookbook?**

That approach is hybrid search with contextual BM25: semantic search over contextual embeddings combined with BM25 keyword search that uses the same chunk-specific context. The summary table of the Claude Cookbook guide "Enhancing RAG with contextual retrieval" (September 13, 2024) lists it at 86.43% Pass@5, 93.21% Pass@10 and 94.99% Pass@20 on the 248-query codebase dataset. Pass@k measures whether the correct chunk is among the first k retrieved. In that table, hybrid search beats contextual embeddings alone at Pass@10 (92.34%) and Pass@20 (94.29%) but trails them at Pass@5 (88.12%). The notebook's printed hybrid evaluation run shows different figures: 88.86%, 92.31% and 95.23%.